A backend developer named Tomasz wants his Claude agent's model calls to run in the United States. He is looking for an extra beta flag to switch on, and his editor shows no such option on the agent's model config in an older Python install.

No separate flag exists. In Claude Managed Agents, the `inference_geo` field, which pins where an agent's model requests are processed, uses the standard `managed-agents-2026-04-01` beta header. What he needs is a newer SDK: the typed field requires `anthropic>=0.121.0` in Python.

```bash
pip install -U "anthropic>=0.121.0"
```

```python
import anthropic

BETAS = ["managed-agents-2026-04-01"]
client = anthropic.Anthropic()
```

He then passes `betas=BETAS` on calls such as `client.beta.agents.create` and sets `inference_geo` inside the agent's `model` object.